Idea, MVP (minimum viable product), Launch and Scale are the four core stages of a startup's journey as one 2026 guide lays them out, each reconsidered for a company that puts AI at the center of its technical and organizational development. The guide asks three things: how each stage looks under those conditions, which tools are right for it, and how founders using the tools are shortening their timelines. That guide is Anthropic's "The Founder's Playbook: Building an AI-Native Startup," available on claude.com.